SOC 2 and ISO 27001 are the examples of named standards that Claude can ask a vendor to reference in a Data Processing Agreement; an annex setting out specific controls is the alternative. One of the two is required when the vendor offers only "industry standard security", a phrase judged to mean nothing for the controller relying on it. The judgment and the requirement are those of `dpa-review`, a skill in the privacy-legal plugin within Anthropic's claude-for-legal repository.